Marisol runs support operations for a furniture retailer. Her team is reworking the outcome labels it uses in Zoom Contact Center, and she wants an internal app that can add new labels, change existing ones and remove old ones, along with the groups they belong to. She needs to know which permission the app should request.

The classic OAuth scopes reference in the Zoom plugin for Claude (`partner-built/zoom-plugin/skills/oauth/references/classic-scopes.md` in anthropics/knowledge-work-plugins, sourced from developers.zoom.us/docs/integrations/oauth-scopes/) answers this. A scope is a named permission tied to a list of APIs, and hers is `contact_center_disposition:write:admin`, described as "Manage your contact center disposition information". Six APIs are associated with it: create, update and delete a disposition, and create, update and delete a disposition set. Listing and getting dispositions sit under a different scope, `contact_center_disposition:read:admin`.